`RequestHandlerExtra` is the type of the second argument, `extra`, passed to an MCP tool handler such as `async ({ query }, extra) => {...}`. The `apps-sdk-messages.md` reference in the `build-mcp-app` skill of Anthropic's `mcp-server-dev` plugin warns against destructuring `{ notify }` from it, because progress goes through its `sendNotification` method instead. A progress update therefore looks like this, where `token` comes from `extra._meta?.progressToken`:

```typescript
await extra.sendNotification({
  method: "notifications/progress",
  params: { progressToken: token, progress: i, total: steps.length, message: steps[i].name },
});
```